**Q: iMessage channel server dies instantly with `authorization denied`. Claude Code on a Mac. Fix?**

That error means the channel's server lacks access to the Messages database at `~/Library/Messages/chat.db`, which macOS protects. The iMessage channel, a research preview plugin that pushes texts into your Claude Code session, exits immediately without that access.

Normally macOS prompts you the first time the server reads the database. If the prompt never appeared, or you clicked Don't Allow, grant access by hand: open **System Settings > Privacy & Security > Full Disk Access** and add your terminal. In a session started with `claude --channels plugin:imessage@claude-plugins-official`, this command at the Claude Code prompt starts the plugin's MCP server with Full Disk Access:

```
/mcp reconnect plugin:imessage:imessage
```